# Two look-alike messages, side by side

Timing and location are good clues for separating the two comment-related refusals on the Security posture page in claude.ai. Both concern the comment stored with an attestation, the value that a member saves on a control. The text on screen can differ in wording or language from the quotations below.

| | Hidden comment | Unloaded comment |
| --- | --- | --- |
| Text | "This control's attestation has a comment that this page no longer shows for your organization" | "This attestation may have a comment that couldn't be loaded." |
| Where and when | Only after **Attest** is clicked in the dialog box, with no earlier sign on the attestation | On the attestation itself and in the dialog box |
| State of **Attest** | Was clickable | Cannot be clicked |
| First step | Contact the Anthropic account team | Reload the page and try again |
| Avoid | Retrying, asking another member to retry, clearing first | Clearing |

The unloaded-comment message is shown on every attestation, including ones that have no comment, so seeing it does not prove that a particular attestation has one. Role makes no difference, and an Owner might see it as well. Clearing an attestation might leave the message in place, while any comment on that attestation is deleted with no way to undo it.

Vocabulary shifts in one situation. When the item is an accepted risk on an automatic control or an information-only control, both messages use "accepted risk" where the table has "attestation" and "reason" where it has "comment."

A refusal that matches neither column has some other cause, because the page can decline a save for reasons unrelated to these two messages.